Amara administers her nonprofit's Slack workspace, where staff already chat with Claude. A volunteer developer asks her whether handing coding work to the assistant from chat is a separate product. Anthropic described the Claude Code and Slack functionality, announced December 8, 2025 in beta as a research preview, as an expansion of the existing Claude app for Slack. What it adds is a relay: Claude can pass tasks from Slack to Claude Code on the web. So the volunteer works through the same Claude app and mentions @Claude with a coding task, and a Claude Code session is created for it. Amara also tells him the condition attached: he needs access to Claude Code on the web for Claude to route coding tasks there.